# Console and Enterprise Admin API keys compared: replacement side by side

Claude Platform has two kinds of Admin API key, the credential that lets a program manage an organization but not call Claude. A Console Admin API key belongs to an organization managed in the Claude Console (`platform.claude.com`). An Enterprise Admin API key belongs to a Claude Enterprise organization managed in claude.ai. One three-step sequence replaces either kind, and only the first and third steps vary.

| Step | Console Admin API key | Enterprise Admin API key |
| --- | --- | --- |
| 1. Create | Make a new Console Admin API key for the organization | Make a new Enterprise Admin API key in claude.ai |
| 2. Switch | Give the program the new key and check that its calls succeed | Identical |
| 3. Delete | Admin keys page in the Claude Console | API settings page in claude.ai |

The first step has no special replacement flow. The new key is produced by the ordinary creation steps for that kind of organization. One exception applies: a key that also reads other organizations is replaced under Centralized Management or, where that isn't available, with one key per organization, because a key created in claude.ai serves a single organization.

The second step is the same for both kinds and has two parts. Changing the program's configuration is one, and confirming that its API calls go through is the other.

For the third step, the addresses are these:

- **Console Admin API key:** https://platform.claude.com/keys/admin-keys
- **Enterprise Admin API key:** https://claude.ai/admin-settings/api-access, reached after signing in by choosing **API** under **Organization settings**

On Claude Models on Google Cloud (Anthropic managed) or Claude Platform on AWS, programs use that platform's credentials instead of an Admin API key.